While reviewing a contractor's onboarding page, security engineer Wei notices clickable Claude Desktop shortcuts that arrive with text already in the prompt box. Some of the text contains punctuation such as `!`, `@` and `/`, and Wei asks whether those characters do anything.

These are SSH links, `claude://code/new` links that open the page for a new Claude Code session on a remote host (Claude Desktop v2.110.0 or later). Their `q` parameter prefills the prompt. In a prefilled prompt, a leading `!` and an `@` file mention are plain text, so `@notes.md` in this link is only text:

```text
claude://code/new?ssh_host=dev.example.com&q=Read%20%40notes.md
```

A leading `/` is the exception, because it can still make the prompt a command. That command runs only if the user sends it, and Desktop doesn't send a link's prompt. Wei tells staff to read the prompt before sending.